For a developer whose goal is to see batch requests, ordinary message requests, and the tokens consumed, any of Claude's three OpenTelemetry configurations will do. SDK tracing from the Anthropic SDK records Message Batches API requests, Messages API requests, and token usage. API tracing from the Claude API records those same three things, and so does the combined setup. The decision can rest on other factors, such as required permission, client coverage, or cloud platform.